`inference_geo` is the data residency dimension on `/v1/organizations/usage_report/messages`, the usage endpoint of Claude Platform's legacy Usage and Cost API for Claude Console organizations. It tracks data residency controls and helps verify geographic routing across an organization. Grouping uses `group_by[]=inference_geo`, while filtering uses the plural parameter `inference_geos[]`, as in `inference_geos[]=us`. The filter accepts `global`, `us` and `not_available`.